# Questions and answers: setting up a release bot with the Claude Agent SDK for Python

**What has to be installed?**
Python 3.10 or later is the prerequisite. The command `pip install claude-agent-sdk` adds the Claude Agent SDK for Python, and code imports it as `claude_agent_sdk`.

**How does the bot get pointed at a repository folder?**
The `cwd` option of `ClaudeAgentOptions`, the SDK's settings object, sets the working directory. Both `cwd="/path/to/project"` and `cwd=Path("/path/to/project")`, using `pathlib.Path`, are accepted.

**Will a reworded system prompt apply to a session that is resumed?**
Not by default. Claude Code builds the system prompt when a session makes its first request, records it, and reuses that record for all later requests, resumed sessions included. This covers a changed custom prompt as well as changed `append` text on the `claude_code` preset. The change applies after the session is compacted, or in a new session.

**Can the prompt be refreshed on each request while its wording is being tuned?**
Yes. Setting `snapshot` to `False` in the `{"type": "custom", ...}` dict, or in the `{"type": "preset", ...}` dict, rebuilds the prompt for every request:

```python
from pathlib import Path
from claude_agent_sdk import ClaudeAgentOptions

options = ClaudeAgentOptions(
    cwd=Path("/path/to/project"),
    system_prompt={"type": "custom", "prompt": "You are a release bot.", "snapshot": False}
)
```

**Which Claude Code CLI versions matter here?**
Version 2.1.257 or later is required. Before CLI 2.1.265, a session that used an `append` or custom prompt recorded it only when `snapshot` was True.